**Reply to a colleague: cache prices across Claude families, and what the cache keeps**

Hi Dana,

You asked whether "a cache read is a tenth of base input" is safe to assume for prompt caching, the feature that reuses a stored prompt prefix. It holds for many models but not all. Claude Fable 5.2, Mythos 5.2, Fable 5.1 and Mythos 5.1 bill hits and refreshes at 0.025x. Claude Opus 5.6, Opus 5.5, Sonnet 5.6 and Sonnet 5.5 bill them at 0.05x. Everything else uses 0.1x, including Fable 5, Mythos 5, Opus 5, Sonnet 5 and the Haiku models.

One consequence is that a hit costs $0.20 per million tokens on Fable 5.2 and Mythos 5.2 ($8 base), on Opus 5.6 and 5.5 ($4 base) and on Sonnet 5 ($2 base).

Writes do not line up that way. A 1-hour write costs $16 per million tokens on Fable 5.2 and Mythos 5.2, $8 on Opus 5.6 and 5.5, and $4 on Sonnet 5, 5.5 and 5.6. The figure is $20 on Fable 5.1, Mythos 5.1, Fable 5 and Mythos 5, and $10 on Opus 5, 4.8, 4.7, 4.6 and 4.5. Sonnet 4.6 charges $6 and Haiku 4.5 charges $2. Remember that Mythos 5.2, 5.1 and 5 have limited availability.

As for what is kept, prompts and Claude's outputs are not stored. The system holds KV cache representations and cryptographic hashes in memory for the entry's lifetime (its TTL) and deletes them promptly after expiry. The feature is eligible for zero data retention (ZDR), with restrictions for Covered Models.

Best,
Ravi